Marta runs a small language school and wrote a Python script that sends forty essay prompts to Claude in one bulk job. Her script asks for the answers on the very next line, and she can't tell whether the work is done yet.

The Message Batches API on Claude Platform processes requests asynchronously, so a script should wait until the batch finishes and only then read results. The Claude Cookbook's tutorial of October 8, 2024 does this with two helpers built on the Python SDK's beta namespace: one polls `retrieve`, and the other loops over `results`. A check for `"ended"` sits between them.

```python
import time
import anthropic

client = anthropic.Anthropic()

def monitor_batch(batch_id, polling_interval=5):
    while True:
        batch_update = client.beta.messages.batches.retrieve(batch_id)
        if batch_update.processing_status == "ended":
            return batch_update
        time.sleep(polling_interval)

def process_results(batch_id):
    for result in client.beta.messages.batches.results(batch_id):
        print(result.custom_id, result.result.type)

# complex_batch_id is the id returned when the batch was created
batch_status = monitor_batch(complex_batch_id)
if batch_status.processing_status == "ended":
    process_results(batch_status.id)
```